The Common Room plugin's my-company-context.md reference, in Anthropic's knowledge-work-plugins repository, describes how company context serves outreach and prospecting. When composing outreach, the context supports the value bridge, which grounds the pitch in the user's specific product and positioning. In prospecting, criteria from the user's ideal customer profile (ICP) are offered as default filter suggestions, under the condition that the user hasn't specified criteria of their own.